A grocery delivery company's infrastructure engineer edited the `RoleDigest` parameter in the CloudFormation command while creating an Amazon S3 bucket for Claude workspace data. Now **Test setup** in the Claude Console reports "Anthropic could not assume the verify role".

The bucket is for customer-owned storage in Enterprise Frontier Safeguards (EFS, in beta), and its IAM roles don't have fixed names. Changing `RoleDigest` gave the roles the wrong names. In the AWS CloudFormation console, she opens the stack whose deploy succeeded and reads **Created time** on **Stack info**. It matches when she first deployed for this bucket, so the cleanup is:

1. Delete the stack. Its bucket and KMS key remain.
2. Delete that unused bucket.
3. Delete any failed stack that has the name in the **Connect storage** dialog's command.
4. Run the dialog's command with the dialog's file.